**The knowledge base of a Claude project**

The knowledge base is where documents that Claude should reference are uploaded in a project. It appears on the right side of the project's main page, under "Context" or "Files." Clicking "Add" or "+" there adds content, and accepted file types include PDF, DOCX, CSV, TXT, HTML and more. Good candidates for upload are reference documents (brand guidelines, style guides, templates), background materials (research reports, meeting notes, requirements docs), examples of work Claude should emulate, and technical documentation or specifications.